**Isn't the Messages API the only way to build on Claude?**

*I've always called the Messages API directly. A colleague mentioned other options and I'm not sure what they meant.*

The Messages API is one of three paths for building with Claude. The other two are the Claude Agent SDK and Claude Managed Agents. What separates them is a trade: how much control you keep versus how much of the implementation you offload to Anthropic. The Messages API is at the high-control end, where you write the agent loop and run your own tools and infrastructure. Claude Managed Agents is at the opposite end, with Anthropic hosting the loop, tool execution, and runtime. The Claude Agent SDK falls between those two.